**Q: For a "forward PE preview" in the `k12-lesson-differentiation` skill, I figure teaching some vocabulary from the next standard is enough. And what do the argumentation and ethics options involve?**

Vocabulary alone isn't enough. In the science reference for Anthropic's `k12-lesson-differentiation` skill, a forward PE preview addresses the next NGSS (Next Generation Science Standards) Performance Expectation in the DCI (disciplinary core idea) progression, and it must be a "conceptual element, not just vocabulary."

Scientific argumentation, another accepted above-level extension, has students evaluate a competing explanation, find evidence to challenge their own claim, or write a rebuttal. The societal/ethical dimension, listed for grades 6–12, asks how the phenomenon connects to a real-world problem or decision.